**Self-test: members and roles in the Admin API's Python SDK**

The Admin API manages an Anthropic organization, and its Python methods sit under `client.beta.organization`. Try each question before reading its answer.

**1. An organization has more than ten members. How many does this loop print?**

```python
for user in client.beta.organization.users.list(limit=10):
    print(f"{user.id}: {user.email} ({user.role})")
```

It prints all of them. `limit` is the page size, and the Python iterator requests later pages by itself.

**2. Someone outside the organization should join as a developer. Is `users.update` the call?**

No. `users.update("user_...", role="developer")` changes the role of an existing member. A new person gets `invites.create(email="user@example.com", role="developer")`. The opposite move, taking a member out, is `users.remove("user_...")`.

**3. Which keyword carries the role when you create a service account?**

It is `organization_role`, as in `organization_role="developer"` on `service_accounts.create`. The plain `role` keyword belongs to `users.update` and `invites.create`. A third keyword, `workspace_role="workspace_developer"`, is used by the two calls that add an identity to a workspace.

**4. Name the first positional argument of each call.**

```python
client.beta.organization.workspaces.members.add(
    ws.id, user_id="user_...", workspace_role="workspace_developer"
)
client.beta.organization.service_accounts.workspaces.add(
    sa.id, workspace_id="wrkspc_...", workspace_role="workspace_developer"
)
```

The first call starts from the workspace: `ws.id` leads, and the person is passed as `user_id`. The second starts from the service account: `sa.id` leads, and the workspace is passed as `workspace_id`.

**5. Can an Admin API key run both calls in question 4?**

The service account call rejects API keys and needs an `org:admin` OAuth token, which the SDK reads from `ANTHROPIC_AUTH_TOKEN`. Adding a person is not one of the OAuth-only operations.